The User management samples are the ones that Claude Enterprise organizations follow when they invite people or add, change or remove members programmatically. The general Claude Admin API examples for those tasks, such as `client.organization.invites.create` and `client.organization.users.remove` in the Python SDK run with an access token from `ANTHROPIC_AUTH_TOKEN`, are written for Claude Console organizations. The Admin API serves both organization types, but their roles differ: Claude Enterprise has its own set, which includes owners and a primary owner.